**My user typed a follow-up while Claude still had a server tool call pending. When can I pass it along?**

Hold it until the turn finishes. In the Claude Messages API, a server tool such as web search can be left waiting while your code runs its client tools. During that time, your user message must contain only `tool_result` blocks. Adding text after them ends Claude's turn too early and fails with a 400 `invalid_request_error`.

Keep continuing until a response's `stop_reason` is neither `tool_use`, which means Claude is calling a tool you run, nor `pause_turn`, which means the server-tool loop reached its iteration limit. At that point, send the held input as a new user message in the same `messages` list. In Python:

```python
messages.append({"role": "user", "content": "Also check the disk usage"})
```